# Questions from users of a Claude Desktop third-party deployment

These answers cover features that Claude Desktop added in July and August 2026. "3P" means a third-party deployment.

**Can I group my Chat conversations?**
Yes. v1.25927.0 (2026-08-04) added Projects to 3P deployments for organizing Chat conversations. You can create a project, begin a new chat inside it, or move chats that you already have into it.

**My administrator turned off the Cowork tab. Do I lose Projects?**
No. Projects stays available even with the Cowork tab turned off.

**Where do I set effort for Claude Opus 5?**
In the model picker. v1.24012.9 (2026-07-24) added a five-level effort selector for Claude Opus 5 to 3P deployments. That release also stated that extended thinking is always on for Opus 5.

**My laptop went to sleep during a Code session. What happens?**
Starting with v1.25927.0, Code sessions interrupted by sleep resumed automatically. You see a banner with a manual Continue button only when resuming isn't safe. Continuing the session in the cloud is the alternative.

**Can Cowork reach files on my Windows mapped network drive?**
In 3P deployments, v1.25927.0 added support for mounting Windows mapped network drives into the Cowork sandbox. That lets shell commands and document processing work with files stored on network drives.

**I once added a network-drive folder in the middle of a session and was told to use the folder picker. Was that fixed?**
Yes. v1.25927.0 fixed the rejection of mapped network-drive folders added mid-session.